**After I retry a refused request with a credit token, where does the Claude API tell me how the redemption went? Is it a running total for the conversation?**

Look at the `usage.fallback_credit` object on the retry's response. It reports the outcome of redeeming the token, and it describes that response only, so it isn't cumulative across a conversation or across several retries.

If you stream, the object comes twice: first in `message_start`, then again in the final `message_delta`.

Fallback credit is in beta, and the outcome object comes with the `fallback-credit-2026-07-01` beta. The `fallback-credit-2026-06-01`, `server-side-fallback-2026-07-01` and `server-side-fallback-2026-06-01` betas put the token fields on a refusal but don't provide the outcome.